**Session reset at login and Claude's request**

A session reset at login, where your server discards the old session and starts a new one when someone logs in, needs extra handling for sign-up from your connector, a beta feature of Claude. The request that Claude sent to your server has to be carried over to the new session. Without that step, the request is gone by the time the person returns to finish connecting.